**Claude Tag memory and attached documents**

Claude Tag, which puts Claude in Slack channels, can save details from a document into its memory for a channel. The user attaches the file and names what Claude should remember from it. What ends up in memory is the set of named details; the file itself isn't saved there. Both parts of the request are needed: the attachment supplies the content, and the instruction says which details to keep.